**Q: `organization_id` on the connector requests list: when is it a 400, when is it a 404?**

On `GET /v1/organizations/connector_requests`, in the beta Connectors API for Claude Enterprise organizations, a 400 points to the format of the value. It is returned when `organization_id` is neither a UUID nor an `org_`-prefixed ID.

A 404 is returned in three cases:

- The organization is not a child of the key's parent organization.
- The Connectors API is not available in that organization.
- The key may read only its own organization and passed a different one.

Only a `read:compliance_org_data` or `read:org_audit` key created for all of a parent's linked organizations can read a child. A missing `anthropic-beta: ce-connectors-2026-09-16` header also returns 404.